**`--header` in the MCP Inspector**

`--header "Name: Value"` sets an HTTP header for an HTTP or SSE server in the Model Context Protocol (MCP) Inspector. The flag can be repeated to set several headers. All three clients (web, CLI, TUI) define it, but the web client requires an ad-hoc HTTP/SSE server, meaning one named directly on the command line rather than loaded from a file.

```bash
mcp-inspector --server-url https://api.example.com/mcp --transport http --header "X-First: one" --header "X-Second: two"
```